An airport parking company keeps copies of its Claude connectivity stack on three clusters, all managed by Argo CD. An engineer adding a lot-occupancy server plans to edit the values for the nearest cluster and leave the automation running as usual.

That plan misses three requirements for adding a route, the name-to-URL mapping for one server, to a Claude Enterprise MCP (Model Context Protocol) tunnel. First, the steps are carried out on each cluster or host that runs the tunnel stack, so all three clusters need them. Second, Argo CD's automated sync should be turned off while the steps are performed. Third, editing the values isn't the end: the last step is applying the change to the running tunnel stack.

On each cluster, the engineer checks the proxy's server certificate, adds the route under `gateway.config.routes`, checks the proxy settings, and applies the change.